Standard custom OpenTelemetry collector setups for Claude for M365, meaning those not delivered by an administrator-managed settings document, include all span attributes. These carry user-generated content: prompt text, tool inputs and outputs, and document URLs. Assistant response text is not included. The allowlist filter that strips sensitive attributes on the Anthropic path does not run here. The organization owns the collected data, and when it scopes access controls and retention it should treat the endpoint as containing prompt, document, mailbox, and calendar content.